Searching the Claude API documentation while building is the job of a plugin that comes built into Claude Code from version 2.1.349 onward. Two conditions apply: the plan has to be Pro, Max or Ultra, and the session has to be an interactive one in the terminal. The plugin is named Claude Platform, and `/plugin` is where a user switches it off.